**Comparing the boundaries set for connectors, agents, pods and Claude Code**

Anthropic's guide "The AI investment firm" does not apply one boundary to every use of Claude. It describes a different limit for each kind of use, as the table shows.

| Subject | What the guide says |
|---|---|
| Connectors that each person signs in to | They use that person's existing permissions, so Claude reaches only what that person can. |
| Agents in general | Each gets only the access its task needs, set by team and business unit, and logs the reasoning behind what it produces. |
| Agents that investigate execution problems | They have read-only access and stay out of the latency-critical path. |
| Pods at multi-manager firms | Skills and memory are kept separate for each pod. |
| Claude Code | It runs with per-user attribution and sandboxing. |

The first two rows differ in what sets the limit. A connector, which links Claude to one of the firm's systems, takes its permissions from the person who signed in. An agent's access is instead sized to its task.

The third row is a narrower case of the second. An agent looking into an execution problem can read, and any fix it finds is proposed as a pull request for an engineer to review. The guide's heading for this rule is "Agents stay out of production paths."

The fourth row applies to multi-manager firms, where a pod is one of the firm's investment teams. A skill there is a written description of how work is done, and each pod's skills and memory stay apart from those of the other pods.